# How to prepare an unattended agent for self-hosted Claude Managed Agents

An agent that runs on a schedule has nobody watching it, so gaps in setup surface late. These steps suit an agent such as a nightly dependency checker that keeps notes in a memory store and calls an OAuth-protected service.

1. **Check the schedule's limits.** Scheduled deployments on a self-hosted server carry limits beyond those of the hosted service. Confirm that everything the agent relies on is something a scheduled deployment can use, and learn when runs are late or skipped, since both can happen.

2. **Get the workers ready for memory.** Syncing memory stores is the job of your own workers. Set them up in the same way as for memory stores in self-hosted sandboxes.

3. **Allow the token endpoint's host.** OAuth refresh depends on it. An agent whose token endpoint host isn't allowed keeps access only until its token expires, which for an unattended job may be between two runs.

4. **Make the budget count what you intend.** Session budgets draw on the server's prices. Until you change them, those are Anthropic's list prices as of your release. Set your own prices in two cases: when running time should count toward the budget, and when the budget applies to your own model ID. The budget's amount is in cents, so "500" means $5.

5. **Decide on dynamic workflows.** This feature is in beta and is switched on by default. It executes agents' scripts inside your server, so make a deliberate choice about leaving it enabled before the first scheduled run.